**Q: What fields does a `channels` entry take in a Claude Code `plugin.json`?**

A `channels` entry declares one message channel, such as a chat app bridge. It is a strict object bound to one of the plugin's MCP servers, and it has three fields:

- `server` is required. It holds the key of the server in this plugin's `mcpServers` that the channel binds to.
- `displayName` is optional. It sets the name shown in the configuration dialog title and defaults to the server name.
- `userConfig` is optional. It lists options to prompt for, in the same shape as the manifest's top-level `userConfig`.

Values saved for those options substitute into `${user_config.KEY}` references in the bound server's `env`.